# Worked Example: Bootstrapping a Skill on Snowflake

Suppose an analyst has Anthropic's Data Analyst plugin installed and types "Set up data analysis for our warehouse". That phrase, like "Create a data context skill" or "Generate a data skill for [company]", triggers Bootstrap Mode of the data-context-extractor skill, which builds a new company-specific data skill. A request such as "Add context about [domain]" or "Improve the [domain] reference" would trigger Iteration Mode instead, for an existing skill.

Following the skill, Claude asks which warehouse is in use. The analyst answers Snowflake, one of the common options alongside BigQuery, PostgreSQL/Redshift and Databricks. Claude connects through the `~~data warehouse` query and schema tools, or checks the session's MCP tools if that is unclear. The sample Snowflake queries are:

```sql
SHOW SCHEMAS IN DATABASE my_database
SHOW TABLES IN SCHEMA my_schema
```

On BigQuery, the samples are `SELECT schema_name FROM INFORMATION_SCHEMA.SCHEMATA` for datasets and a `SELECT table_name` query on `project.dataset.INFORMATION_SCHEMA.TABLES` for tables.

The analyst names the 3-5 most-queried tables, and Claude pulls their schema details. Among the questions that follow, the one marked critical is: "When people here say 'user' or 'customer', what exactly do they mean? Are there different types?" Claude notes any distinction between users, accounts and organizations, their 1:1, 1:many or many:many relationships, and the linking ID fields.

To write the files, Claude uses `references/skill-template.md` for `SKILL.md`, the appropriate dialect notes from `references/sql-dialects.md`, and `references/domain-template.md` for reference files. It zips the result and presents it with a summary of what was captured.